**I edited one thing, the Claude Tag reply mode for a channel, and the event lists two changed fields. Did I double-submit?**

No, a single edit produces that. Every change to the `reply_mode` setting puts both `self_sleep` and `wake_level` in the `updated_fields` of `ccr_agent_updated`, the Activity Feed event recorded when a setting changes on a Slack channel or workspace. The feed uses its own names there, so searching for `reply_mode` finds nothing.

If you count changed settings, treat the pair as one `reply_mode` change. Both names appear whichever way the mode was changed. The Claude Tag API is in beta and open to Claude Enterprise organizations only.